A junior developer at a game studio has a spreadsheet with several columns about one Claude plugin: `code-review-helper`, `marketplace_01HxQ3v9KpZ2mTn8RwLc4Ys7`, `pluginver_01KaZmQpRsTuVwXyZ2b4c6d8` and `plugin_01JyHfbRkZvD1gW7oTqXc3Ne`. He needs to know which value belongs in the URL of his lookup request.

The prefix settles it. In the Claude Plugins API, the Get Plugin endpoint `GET /v1/organizations/plugins/{plugin_id}` takes one path parameter, `plugin_id`, which is a string holding the Plugin's ID. That ID starts with `plugin_`, so the last value is the right one:

```bash
curl https://api.anthropic.com/v1/organizations/plugins/plugin_01JyHfbRkZvD1gW7oTqXc3Ne \
    -H 'anthropic-version: 2026-10-21' \
    -H "Authorization: Bearer $ANTHROPIC_API_KEY"
```

The other columns match response fields such as `name`, `marketplace_id` and `latest_version_id`. His studio can make the call because it is a Claude Enterprise organization without HIPAA readiness enabled; the Plugins API is not available to Claude Platform (Claude Console) organizations.